**How to set up support data for the Agent SDK workshop's freeform breakout**

These steps prepare data for the `support` tool category in the freeform breakout of Anthropic's Agent SDK workshop (anthropics/agent-sdk-workshop). The breakout's data directory, `02-breakouts/freeform/data`, starts out empty on purpose, and you fill it with JSON files for whichever tool categories you turn on.

**1. Start from existing data.** The easiest path is to copy the data directory of another breakout that resembles your use case. For a support scenario, the customer-support breakout is the close match:

```bash
cp ../customer-support/data/* .
```

**2. Edit the customers.** The `support` category uses two files, `customers.json` and `tickets.json`. The first is an array of customer records whose IDs begin with `C-`:

```json
[{"id": "C-...", "email": "...", "name": "...", "plan": "...", "status": "...", "notes": "..."}]
```

Replace the names, emails, plans, statuses and notes with ones from your scenario.

**3. Edit the tickets.** Every ticket has an ID that begins with `T-`, a `customer_id` in the `C-` form, a `subject`, a `status` such as `open`, a `priority` and a `thread`:

```json
[{"id": "T-...", "customer_id": "C-...", "subject": "...", "status": "open", "priority": "...", "thread": [{"from": "...", "at": "...", "body": "..."}]}]
```

The `thread` is the array of messages on the ticket. Give each message three fields: `from`, `at` and `body`.

**4. Keep the shapes while changing the content.** Rewrite the values to match your scenario, but leave the file names and field names as shown, since these are the shapes the category expects.